# Worked example: a new analyst sees "Almost there" in Claude for Government

An analyst, `dana@sub.example.gov`, tries Claude for Government for the first time. The agency's identity provider accepts her, and then a page titled **Almost there** says: "You signed in successfully, but you haven't been added to an organization yet."

**Reading the message.** Authentication worked, so the problem is routing. Either no routing rule (a condition paired with the organization that matching people join) matched Dana, or the rule's organization is deactivated.

**Finding the attempt.** The tenant administrator opens the Identity and access page and looks under **Rejected sign-ins**, the list of people who were turned away at sign-in. Dana's entry shows her as the person who tried and gives the time of the attempt.

**Testing her address.** The administrator clicks **Test in preview** on the entry, which fills Preview routing with Dana's email. The preview changes nothing; it only reports how the address would be routed. In this tenant, `sub.example.gov` is a verified domain, but the only sign-in rule is for `example.gov`. Email domain rules match exactly, so nothing covers her.

**Adding a rule.** The administrator adds a sign-in rule for `sub.example.gov` that points to Dana's organization. That rule applies to everyone on the domain, and sign-in rules can move existing members at their next sign-in. Previewing a colleague who already has an account would show only which rule matches that colleague, not whether they would be moved or refused, so the preview cannot settle that question.

**Afterward.** Dana signs in again and is placed. The administrator has nothing to delete: once a person is placed, Claude for Government automatically removes their entries from **Rejected sign-ins** and from the **Synced, not routed** list of unlinked directory entries.